Is the job web diagnostics, or is it really the runtime for joining a meeting or session? Does it need device checks alone, network checks alone, or the full set of diagnostics? Will the renderer target be `video-tag` or a canvas-based renderer? A developer working with the Zoom Probe SDK answers these questions first when following the Zoom plugin's Probe SDK runbook, which expects the web diagnostics case and groups all three under step 1, "Confirm Integration Surface".